Authenticating an MCP server in Claude Code does not require the interactive `/mcp` menu as of version 2.1.186, because it can be done directly from the CLI. Users working over SSH can finish the process using the `--no-browser` stdin redirect support. The two commands introduced for this are `claude mcp login <name>` and its counterpart `claude mcp logout <name>`.